**What lets people and agents be proactive**

Being proactive about what a team needs next requires a clear goal, and this holds equally for human teammates and for AI agents. If the goal is missing, neither group can take that initiative. A team preparing to work with agents should therefore confirm that its goal is written down and that every member can point to it. Claude Academy's course "Building Effective Human-Agent Teams" calls this goal the team's north star.